Claude Opus 4 and Claude Sonnet 4, the Claude 4 models launched on May 22, 2025, handled extended thinking output in two parts by default. The readable part was a summary of the model's full thinking process. The full thinking was also returned, but encrypted, and the Claude API placed it in the `signature` field of the `thinking` block.